**Rate limits on the two Google Cloud offerings**

For Claude Models on Google Cloud (Google managed), Google Cloud is the party that manages rate limits. For Claude Models on Google Cloud (Anthropic managed), Anthropic manages them. The split matches who operates each offering: Google runs Claude models within Agent Platform in the first case, and Anthropic runs the Claude API in the second.